Which version of Anthropic's setup template matches a given External Storage can be read from Terraform. The recorded version is the one whose IAM role names the storage turned out to use when it was activated. Storage with no recorded version, such as storage awaiting activation or held outside S3, shows null. The Anthropic Terraform provider reports this in the read-only `setup_template_version` attribute of `anthropic_beta_external_storage`.